Forty test questions, each run twice: that is the eval for a dog-grooming salon's Claude-powered appointment bot. Its developer is unsure whether to save forty averaged rows or eighty, and whether later tuning rounds should overwrite the first file.

The default layout for eval hill-climbing (rerunning a fixed eval after each change to the app) settles both points. `results.jsonl` holds one JSON object per (case, rep) pair, where a rep is one repeat run of a case, so a run here yields eighty lines. Beside it, `summary.json` serves as the header for that variant of the app. Each variant has its own copies: the pair appears in `baseline/` and again in `v1/`, `v2/` and every later round directory, so the starting results remain available for comparison.